**Q: Where does my own tool go when creating an agent from the terminal? Somewhere inside the built-in toolset's `configs`?**

It gets a separate `--tool` flag. On `ant beta:agents create`, the Managed Agents (beta) command in Anthropic's `ant` CLI, a custom tool is an entry with `type: custom`, a `name`, a `description` and an `input_schema` that describes its input:

```sh
ant beta:agents create \
  --name "Docs Agent" \
  --model '{id: claude-opus-5-6}' \
  --tool '{type: custom, name: search_docs, description: Search the docs, input_schema: {type: object, properties: {query: {type: string}}}}'
```

The value is relaxed YAML with unquoted keys, and strict JSON works too. Because `--tool` is repeatable and adds one element per use, the built-in `agent_toolset_20260401` entry can sit beside it in another `--tool` flag. Any `--tool` flag replaces a `tools` array supplied on stdin.